**We alternate between Claude Opus 5.5 and Claude Fable 5.1 within a session. Surely if one understands the other's thinking, it works both ways?**

It works in one direction only. Claude Fable 5.1, like Claude Mythos 5.1, reads thinking blocks produced by Claude Opus 5.5, so moving up keeps the reasoning. Claude Opus 5.5 reads no blocks from Claude Fable or Claude Mythos models.

A turn routed from Claude Fable 5.1 to Claude Opus 5.5 is therefore a downgrade: the unreadable blocks are left out of that call with the reason `model_binding_mismatch`. The request returns 200 whether `prefix_mismatch_behavior`, the setting for edited histories, is `"error"` or `"drop_block"`. Model switches work this way on the Claude API and on every platform that offers both models, Amazon Bedrock and Microsoft Foundry included.